**Q: What does a single federation rule look like when it comes back from the Claude API? I'd like to know how to recognize one.**

In the example response for List Federation Rules (`GET /v1/organizations/federation_rules`), each item in `data` has `"type": "federation_rule"` and an `id` that starts with `fdrl_`. An abridged rule looks like this:

```json
{
  "id": "fdrl_01SDCCSbTxrXDpWc1phhtcfK",
  "name": "prod-deploy-pipeline",
  "type": "federation_rule"
}
```

Besides `name`, the example rule carries `description`, `issuer_id`, `issuer_name`, `oauth_scope`, `token_lifetime_seconds` and `attributes`, plus two nested objects, `match` and `target`. That list isn't complete, since workspace and audit fields appear as well.